`CLAUDE_CODE_DISABLE_BUNDLED_SKILLS` is a Claude Code environment variable that removes bundled skills and bundled workflows when set to `1`. The `disableBundledSkills` setting is its equivalent. Skills from other sources stay in place, namely those from installed plugins, from `.claude/skills/`, and from `.claude/commands/`. Built-in commands such as `/init` remain typable, though the model no longer sees them.

```bash
export CLAUDE_CODE_DISABLE_BUNDLED_SKILLS=1
claude
```